**My Inference hooks handler switches on the frame's top-level `type`. What belongs in the default branch?**

Put an allow verdict there, sent with HTTP 200:

```json
{
  "action": "allow"
}
```

In Inference hooks, available only to Claude Enterprise organizations, each frame is a request waiting on your AI security server's verdict. You can skip an unknown field, but you can't skip a new event type, because the request still needs a verdict. An error status would be logged as a webhook failure, and sustained failures trip the circuit breaker that stops enforcement. One consequence to plan for: this default also allows every file until you write rules for the file frame.